A backend engineer named Tomasz maintains a gateway that relays Model Context Protocol (MCP) traffic, and he keeps running into questions about reconnection and ordering guarantees. A colleague once forwarded him an old calendar invite for a call on these topics, and he is not sure the time on it still holds.

Reconnection, resumption and delivery guarantees belong to the MCP Transports Working Group, which evolves MCP transport bindings. The group holds a regular meeting every week. Its current time and the details for joining are listed at meet.modelcontextprotocol.io (https://meet.modelcontextprotocol.io). Rather than trusting the forwarded invite, Tomasz checks that site for the Transports meeting and copies the current slot and joining details into his own calendar.